**Claude on Android: I'm inside a chat right now and want to give it a better name, or maybe just trash it. Where's that hiding?**

Look at the top right of the screen. In Claude for Android, with the conversation open, tap the "⋮" menu there and then tap "Rename" or "Delete." If you pick "Delete," a confirmation prompt appears and you need to tap "Delete" again before the conversation is removed. These steps are for Claude for Android, which Google Play lists as Claude by Anthropic, on consumer products such as Claude Free and Claude Pro.